**get_viewer, introspect and build_query**

`get_viewer`, `introspect` and `build_query` are the three TRES MCP tools used by the `tres-invoice-bill-matching` skill, part of the TRES Finance plugin for Claude Code. `get_viewer` supplies organization identity, and the skill begins with it so that the user is told "You're connected to **{orgName}**." The other two serve schema discovery. When a query or mutation fails with "unknown field" or "invalid enum", the skill tells Claude to call one of them and adjust instead of guessing:

```
introspect(<TypeName>)
build_query(<operationName>)
```